Sofia coordinates operations for a marketing team and wants a notice each time a teammate loses a skill that Claude had switched on for them. The notice should say which skill it was and whom to ask about it.

The `claude_skill_auto_disabled` activity in the Claude Compliance API (`GET /v1/compliance/activities`) covers a skill that was turned on automatically and then turned off automatically. Several optional fields fill out her notice. `skill_id` and `skill_name` identify the skill. `shared_by_user_id` is the member who shared it, for a skill that had been turned on because it was shared. `skill_version` is the version the member had just before it was turned off, and it is absent when not known.

All four are optional and nullable, so the developer building Sofia's notice leaves out any line whose field has no value.